# Leaving user, project and local settings out of a snapshot

To preview Claude Code settings without user, project or local settings, hand an empty array to the TypeScript Agent SDK's alpha `resolveSettings()` function. Endpoint-managed policy loads regardless of that choice, so the empty array does not exclude it. If you pass nothing, every source is loaded. The option that takes this list of filesystem sources, a `SettingSource[]`, is `options.settingSources`.

```typescript
import { resolveSettings } from "@anthropic-ai/claude-agent-sdk";

const { effective } = await resolveSettings({ settingSources: [] });
```